A financial advisor at a small firm keeps her clients' records in Flourish and already uses Claude for other desk work. She is tired of switching windows and wonders whether she can look at that client data from inside Claude.

The Claude marketplace has a listing for this, named Flourish Financial, at claude.com/marketplace/plugins/flourish-financial. Its tagline reads "Securely access and analyze Flourish client data from Claude." The connection runs through the Flourish MCP Server, the component that supplies Claude with tools for working with Flourish data. The listing page carries an "Add to Claude" link, which opens in a new tab, and that link is her starting point for bringing Flourish client data into Claude.